**Q: The `description` on a Claude tool is basically a code comment for my teammates, isn't it? I was going to put "TODO" there.**

Write a real one, because Claude reads it. In the Claude Messages API, Claude weighs two things to determine when to call a tool: what the user asked and what the tool's description says. With the default `tool_choice` of `{"type": "auto"}`, a call happens when the request maps to the tool's described capability and the answer isn't already in context. A placeholder describes no capability to match. One plain sentence stating what the tool does is a good model:

```python
{
    "name": "get_weather",
    "description": "Get the current weather for a given location.",
    "input_schema": {
        "type": "object",
        "properties": {
            "location": {
                "type": "string",
                "description": "City and state, e.g. San Francisco, CA",
            }
        },
        "required": ["location"],
    },
}
```